**Theme sound on/off state in Claude Code mods**

Theme sound is the audio a Claude Code mod adds by passing `sound` to `$.theme.set`. It plays only in the Claude Desktop app's Code tab, on Claude Code v2.1.329 or later. It starts off, and the user enables it with the speaker button in the session's title bar. Once enabled, it remains on for other sessions and other themes on that device until the user switches it off, signs out, or changes accounts. A user may therefore hear your theme the moment it loads, so pick each layer's `gain` (loudness, 0 to 1) with that listener in mind.